`Did you mean one of`, followed by a list of accepted tool types, is how the Claude API continues its 400 after `'claude-opus-5-5' does not support tool types: computer_20251124.` The cause is a `tools` entry of the earlier computer type sent to Claude Opus 5.5. Claude Sonnet 5.6 and Claude Opus 5.6 refuse that entry too, and Amazon Bedrock is no exception for them. Take out the `name` and the display size, send no beta header for it, and declare `{type: "computer_toolset_20260801"}`.